**Aiera plugin: index and sector tools**

The Aiera plugin, a Claude marketplace listing for Aiera's financial data APIs, has three tools for indexes and sectors:

```
get_available_indexes
get_index_constituents
get_sectors_and_subsectors
```

The first two are the index tools, one named for the available indexes and one for an index's constituents. The third is the plugin's only sector tool, and its name covers both sectors and subsectors. These three open the plugin's list of 18 tools.